# Checklist: before you quote an Anthropic cost figure in a slide

Cost results for Claude models come with conditions. Answer these questions before a number leaves your notes.

**1. Which problem set produced it?** On BrowseComp, a benchmark for browsing agents, the verdict on delegation flips with the set. An orchestrator is a lead model that passes work to a worker model. On 10 selected problems that the model reliably solved, a Claude Fable 5 orchestrator with one Claude Sonnet 5 worker averaged $6.45 USD per run, about half of the $11.99 USD for Claude Fable 5 alone. On the full, harder set, Fable 5 alone reached the accuracy of the orchestrator configuration measured there for 22% to 30% less.

**2. How were the problems chosen?** The ten came from a 26-problem slice. A problem stayed if the delegated configuration answered correctly in all 5 runs and Fable 5 alone answered correctly in both archived runs.

**3. Were both sides run again?** No. The 50 delegated runs are the same ones used for selection, so their accuracy is not fresh evidence. Only Fable 5 alone was rerun, and across archived and new runs it was right 68 times out of 70.

**4. What is the uncertainty?** Delegated figures in that comparison carry a measurement band of about 20%.

**5. Is the number re-priced from records?** Anthropic's prompt caching factors for SWE-bench Pro, a coding benchmark, are re-pricings of recorded token counts. Each factor takes the cost with all input tokens at the input price and output tokens as recorded, then divides by the cost as a customer's organization is metered. The first request of a task is priced as a cache write. Write "would cost" on the slide.